**Q: Planning to register one OAuth app for our website and another for our connector, both signing in with Claude. We'd match users on `sub`. Sound OK?**

That plan can split your users. The `sub` user identifier is specific to each OAuth app, so one person who signs in through both apps arrives with two different values and can end up with two accounts. Keep sign-in on a single production app for the life of your integration. One app can serve both surfaces: if your product and your connector use different redirect URIs, register one when you create the app in the Claude Console and add the other on the **Settings** tab. Signing in with Claude is a Beta Service, so behavior can change.